A platform engineer, Kofi, keeps filing tickets with his company's Owner whenever Claude needs a new service credential or access to another repository to help the engineering channels in Slack. The Owner is busy, and each ticket waits for days.

If the organization is on the Enterprise plan, the Owner can make Kofi a Claude Tag admin: a member whose custom role includes the **Claude Tag Admin** permission, which allows administering Claude Tag (Claude in Slack) without the Owner role.

As a Claude Tag admin, Kofi can create and edit bundles, the packages of access that Claude uses, including their credentials, domain entries, repository grants, and plugins. He can also attach a bundle to the organization, a workspace, or a channel. He could build one bundle with the engineering repositories and attach it to each engineering channel. Bundles on channel name patterns stay Owner-only.